Brand Voice, Tribe AI's plugin for Claude Cowork, uses seven MCP connectors, each of which links the plugin to an outside platform through a server URL:

- Notion: `https://mcp.notion.com/mcp`
- Atlassian: `https://mcp.atlassian.com/v1/mcp`
- Box: `https://mcp.box.com`
- Microsoft 365: `https://microsoft365.mcp.claude.com/mcp`
- Figma: `https://mcp.figma.com/mcp`
- Gong: `https://mcp.gong.io/mcp`
- Granola: `https://mcp.granola.ai/mcp`